`configs` is the per-tool settings array of the `agent_toolset_20260401` entry, which provides the built-in toolset in Claude Managed Agents (beta `managed-agents-2026-04-01`). An object in this array that pairs a tool's `name` with `"enabled": false` switches that one tool off. The following JSON fragment, from a `POST /v1/agents` body, disables `bash`:

```json
"configs": [
  { "name": "bash", "enabled": false }
]
```